**Why a plugin's tools aren't available right after installing it on claude.ai**

Someone who installs a Claude plugin in claude.ai chat or Cowork may find that the tools from its remote MCP server don't work yet. One step remains: open the plugin's page, find the server under **Connectors**, add or connect it, and complete the server's OAuth sign-in. That listing comes from the server entry in the plugin's `.mcp.json` file. In Claude Code the **Connectors** step doesn't apply, since Claude Code makes the connection to the server itself.